A platform administrator, Henrik, wants every developer in his organization to have the same tool servers without each person configuring them. Most of the servers are reached over the network, but one entry launches a local program.

Claude Code 2.1.259 added the `managedMcpServers` managed setting for this. It lets organizations provide HTTP/SSE MCP servers to every user. Entries have the same shape as those in `.mcp.json`, so Henrik can follow the format he already knows from that file.

One limit affects his list: entries that name a command to run are skipped. His HTTP and SSE servers can be provided through `managedMcpServers`, while the entry that launches a local program will be skipped if he puts it there.